Omar, a procurement manager, wants the notes that Claude kept in his old cloud provider setup to follow him into Claude Enterprise. His IT team's email also says to turn something on in a browser before touching the desktop app, and he wonders why.

The setting is memory. After Claude Desktop migrates to Claude Enterprise, the earlier notes are listed as **Notes from Cowork** in **Settings > Privacy > Import**, and they can be added to memory only while memory is on.

Because IT asked for memory first, Omar signs in to claude.ai in a browser with his company account and turns on memory in his settings. Then he starts the migration steps in Claude Desktop. A colleague whose IT team didn't ask for this turns memory on after signing in, if it isn't on yet, and then clicks **Add to memory**.